**Q: I just took over our Claude Desktop on 3P deployment. When someone opens a Code session, how do the settings I configured actually reach it?**

Claude Desktop on 3P (the third-party deployment) has two routes for handing a configuration key to a Code session. Some keys go in directly and are called always-applied keys: the app passes them to the Claude Code process as environment variables or launch options. `inferenceModels` and `managedMcpServers` are examples. The other route is managed policy. A single key can use both: with `builtinToolPolicy`, a tool set to `"ask"` is always applied, while an argument-scoped rule such as `Bash(curl *)` is applied as managed policy. When you troubleshoot a key in Code, first work out which of the two routes it takes.